**An error associated with reusable workflows**

Reusable workflows, the GitHub Actions workflows that other workflows call, are the typical setting for one particular error in the Claude Code GitHub Actions integration. The message reads "Workflow validation failed". Reusable workflows are the usual case and not necessarily the only one. Troubleshooting starts with the workflow's syntax and with confirming that every required parameter is being passed.